If Remote Control is off after an update to Claude Code 2.1.339, check the settings files for `disableRemoteControl: true` and delete it, since that release reads the setting differently. Users also see a question in the terminal before the feature switches on by default. An administrator keeps the ability to turn it on through `managed-settings.json` or MDM, and the setting for that is `remoteControlAtStartup`.